**Progress updates: the per-call limit and interleaved thinking**

Progress updates (Claude API beta) are notes in `thinking` blocks that supported models, Claude Mythos 5.1 and Claude Opus 5.5 for instance, place before tool calls. The ceiling is 1 update per tool call, and none is guaranteed, because Claude can skip any of them. They do not depend on interleaved thinking: updates show up whether it is used or not, and a single response may include the two together.